# Forum answer: "My Claude API analyst bot sends everything on every request"

**The question.** A developer's sales-analysis bot puts a large order table, a long pricing policy, dozens of tool definitions and several pages of procedures into each request. First tokens arrive slowly. What can come out?

**The answer.** Each of those four items has its own route out of Claude's context.

*The order table.* For tabular data, use code execution. The table lives as a file in a sandbox and Claude queries it there.

*The pricing policy.* Put a long document behind a tool that returns just the page or the fields the task needs. The remainder never enters the context.

*The tool definitions.* Tool search holds deferred definitions outside the context until Claude loads the ones a request calls for.

*The procedures.* Skills do for instructions what tool search does for tools: the text waits outside the context until it is needed.

None of the four is free. Each can add a call or shift tokens to another place, and the model may spend turns retrieving material that used to sit in front of it. A question that needs most of the pricing policy, for instance, might take several fetches where an inline copy took none. Try the changes against your eval and keep those that it supports.

**Follow-up from the asker.** "A Claude documentation page gives general advice that seems to conflict with one of these methods. Which wins?"

Neither wins by default. State the conflict openly, test both on your workload, and follow the eval.